Foundation-tier baseline establishment, the entry level in Anthropic's Zero Trust for AI agents guide, is manual work. The organization documents an agent's intended capabilities and access patterns, defines the boundaries that should trigger alerts, and reviews and updates those definitions as the agent's functions evolve. At the next tier, Enterprise, it deploys monitoring that observes agent behavior and establishes statistical baselines, which identify typical tool usage patterns, access frequencies and data volumes.